**`tool_inputs`: manual accumulation in the Anthropic Python SDK**

`tool_inputs` in the code below is a dictionary that maps each content block's `event.index` to its accumulated JSON string. It is filled while iterating `client.messages.stream(...)`, here with `claude-opus-5-6` and fine-grained tool streaming enabled through `eager_input_streaming`. The entry is created at block start, extended on every input delta, and parsed under a guard at block stop.

```python
import json
import anthropic

client = anthropic.Anthropic()

tool_inputs: dict[int, str] = {}

with client.messages.stream(
    model="claude-opus-5-6",
    max_tokens=1024,
    tools=[
        {
            "name": "get_weather",
            "description": "Get current weather for a city",
            "eager_input_streaming": True,
            "input_schema": {
                "type": "object",
                "properties": {"city": {"type": "string"}},
                "required": ["city"],
            },
        }
    ],
    messages=[{"role": "user", "content": "Weather in Paris?"}],
) as stream:
    for event in stream:
        match event.type:
            case "content_block_start" if event.content_block.type == "tool_use":
                tool_inputs[event.index] = ""
            case "content_block_delta" if event.delta.type == "input_json_delta":
                tool_inputs[event.index] += event.delta.partial_json
            case "content_block_stop" if event.index in tool_inputs:
                raw_input = tool_inputs[event.index]
                try:
                    parsed = json.loads(raw_input)
                except json.JSONDecodeError:
                    print(f"Invalid tool input: {raw_input}")
                else:
                    print(f"Tool input: {parsed}")
```